Before a quarterly investment committee meeting, an asset manager named Elena needs three things. She has to show how the firm's buildings compare with the areas around them, bring ideas for what to buy next, and hand the committee a written summary backed by numbers. The Claude marketplace listing for the Yardi Matrix plugin describes a capability for each. It says Yardi Matrix can benchmark portfolios against their markets, which fits the comparison. It says the plugin can surface distressed assets and acquisition opportunities, which fits the search for purchases. For the written summary, the listing says Yardi Matrix can generate data-rich market intelligence reports. These capabilities are stated as the listing's own claims about the plugin.